Sending `SIGTERM` to a Claude Code self-hosted orchestrator with default settings stops its running `spawn-runner` hooks right away. To let in-flight hooks and an unanswered poll complete first, give the orchestrator a drain window. It takes no more spawn requests during that window and stops whatever remains when time is up. The window is configured in seconds through `--shutdown-drain-sec`, available from Claude Code v2.1.299, with a ceiling of 3600 that is checked at startup. The orchestrator belongs to self-hosted environments (Team and Enterprise public beta).

```bash
claude self-hosted-runner orchestrator --hooks-dir ./hooks --shutdown-drain-sec 120
```